**A check on MCP server declarations that needs no API auth**

Every MCP server that a plugin declares, whether in `.mcp.json` or in the `mcpServers` key of `plugin.json`, can be classified without calling Claude and without Anthropic auth. The classification is static and deterministic. It is implemented in the shell script `lib/pin-check.sh`, and `test-pin-check.sh` holds the golden vectors for it. This step is the static pin check of scan-plugins, a GitHub Action in anthropics/claude-plugins-community, where it runs separately from the AI review and still executes when credentials are absent.